**Briefing: The Tools and Search Features of the Expedia Plugin for Claude**

*Subject.* Expedia's plugin in the Claude marketplace lets a user plan a trip with Expedia from within Claude. The listing describes it as a source of real-time prices and availability for flights and hotels.

*Who can use it.* Availability is limited by region. In the words of the listing, the plugin is "Currently available for travelers in the US."

*Tools.* A tool here means a named function that the plugin provides to Claude. The Expedia plugin lists three of them:

```
search_hotels
search_flights
get_hotel_pdp_offers
```

Two of the three names, `search_hotels` and `get_hotel_pdp_offers`, refer to hotels. The remaining one, `search_flights`, refers to flights.

*Hotel features.* A user searches for hotels by giving a destination and dates. The hotels can then be viewed on a map.

*Flight features.* Flight options can be compared side by side.

*The two searches compared.*

| | Hotels | Flights |
|---|---|---|
| Tool names that mention it | `search_hotels`, `get_hotel_pdp_offers` | `search_flights` |
| What the user can do | Search by destination and dates | Compare options |
| How results are seen | On a map | Side by side |
| Prices and availability | Real-time | Real-time |